When Claude Fable 5.2 hands off more work to subagents (secondary agents it launches) than a task calls for during testing, leftover prompt text is one thing to check. Lines urging delegation may sit in the system prompt, in a skill, or in an agent file written for an earlier model. Anthropic advises reading all of these ahead of the migration and deleting the standing delegation instructions that no longer serve a purpose once over-delegation shows up.